A product manager for an internal assistant wants a list of what colleagues ask it, so that she can plan new features. The developer on her team has been adding logging lines to every screen that sends a message.

One hook in the Python Agent SDK (`claude-agent-sdk`) can replace them. A hook is a callback tied to an event, and the `UserPromptSubmit` event is called when a prompt is submitted. Its input type is `UserPromptSubmitHookInput`. Besides the base fields shared by all hook inputs, such as `session_id`, and the `hook_event_name` field, it carries `prompt`, a `str` containing the submitted prompt.

```python
def log_prompt(hook_input):
    print(hook_input["session_id"], hook_input["prompt"])
```

The callback should finish quickly. When the `HookMatcher` omits `timeout`, the default for `UserPromptSubmit` is 30 seconds, compared with 600 for most events.